Logs from a ski-resort concierge app record which Claude model answered each guest, and the on-call engineer wants a column showing how hard the model was told to work. Most requests left that setting blank, so he needs to know what blank meant.

The setting is the effort parameter, and a blank means that the model's default effort applied. On the Claude API, the defaults are:

| Default | Models |
| :-- | :-- |
| `high` | Claude Fable 5.2, Claude Sonnet 4.6 |
| `medium` | Claude Opus 5.6, Claude Sonnet 5.6, Claude Haiku 5.5 |

He can fill the column from this mapping for Claude API traffic. One case needs separate handling: when Anthropic's model comparison shows no default effort value for a model, that model does not support the parameter at all. The log should read "not supported" for such a model instead of guessing a level.